**What the single-key wrapper adds to a tool result**

The single-key wrapper, `{"INVALID_JSON": "<the unparseable input you received>"}`, is a convention for returning bad tool input to Claude after fine-grained tool streaming (`eager_input_streaming`) on the Claude API. Nothing forces it, since a `tool_result` block's `content` does not have to be JSON. It brings two advantages. Claude can see unambiguously that the application received invalid JSON, and the original raw string is preserved for debugging. The convention does not extend to a strict tool call whose block stays open, because the next request leaves that call out.